# Decision guide: matching a deployment pattern to your workload

With Claude Managed Agents self-hosted sandboxes (beta, header `managed-agents-2026-04-01`), a `self_hosted` environment is a work queue. Each session becomes a work item, and a *worker* on your infrastructure claims it and runs the agent's tool calls. You decide how workers come into existence.

| What you want | Pattern |
| --- | --- |
| A process that keeps running and serves the queue | Always-on worker |
| Workers that start in response to an event | Workers triggered from webhooks |
| A separate sandbox for every session | One sandbox per session |

**If you pick one sandbox per session,** a second choice follows, because something has to launch each sandbox. Three launchers are available:

- the Helm chart, on Kubernetes
- a spawn script
- the SDK poller

**If you already operate Kubernetes,** the Helm chart is what Anthropic's documentation tells you to use there, which settles the launcher question for a cluster.

**If you prefer a sandbox vendor,** check whether it has written its own instructions. Blaxel, Daytona, E2B, Modal, Namespace, and Superserve are among the providers that publish a guide to using their platforms with Managed Agents. Those guides come from the providers themselves.

**If your platform appears in no list,** you can still use it. A worker can be built on any sandboxing platform, and Anthropic's self-hosted sandbox documentation describes how.

The model plays no part in this decision. It is configured on the agent rather than the environment, and self-hosted sandboxes support every Claude model available in Managed Agents.